Scores of 43%, 68% and 84% on the agentic search benchmark BrowseComp came from three models run with the same setup, Anthropic reported in April 2026. Opus 4.6 reached the 84%, Opus 4.5 scaled to 68%, and Sonnet 4.5 held at 43% whatever compaction budget it received. Anthropic's agent harness article used these results to show models improving at choosing what to remember. The technique involved, in which Claude summarizes past context to keep continuity on long-horizon tasks, is compaction.